**Q: I got a 403 while validating an external key on the Claude API. Where do I find the specific error code, and does this endpoint have one of its own?**

Look at `error.details.error_code` in the response body. Validate External Key (`POST /v1/organizations/external_keys/{external_key_id}/validate`) can return the code `sandbox_egress_restricted`, which comes with HTTP status 403. The endpoint can also return the general HTTP errors that any Claude API method can return, so your error handling should cover those as well. Keep this case separate from a failed KMS check: when Anthropic's encrypt/decrypt roundtrip fails or times out, that outcome is reported as `status` set to `"failure"`, with a message in the `error` field.